The `enforcement_status[]` filter, new on October 21, 2026, applies when you list user profiles on the Claude API. A user profile tells Anthropic which of your end customers a request is for, and profiles have their own `/v1/user_profiles` endpoints. Listing with this filter finds the profiles that have an open restriction or ban from Anthropic. It arrived together with the `enforcement_status` and `enforcement_actions` fields on each profile.